Developers at a mobile app agency complain to Priya that Claude Code asks permission dozens of times a day for routine build commands. She has a small program that can tell which commands are safe and would like it to decide.

A hook delivered from the Enterprise Admin Console, which Claude Code 2.1.336 or later runs as a command on the developer's computer, can approve a tool call. When the hook answers `allow`, Claude Code runs the call without asking the developer. There is one exception: a deny or ask rule that matches the call still takes effect.

Priya should weigh one consequence before saving the JSON. A Bash command that her hook approves runs outside the sandbox by default, so her program's approval removes the prompt and, unless something turns the sandbox on, the command runs unsandboxed.